Critical system failures, urgent security issues and time-sensitive problems share a parent in Anthropic's example categories for classifying support tickets with Claude: emergency support. Billing inquiries and subscription changes sit with password resets and account access issues under account management. A software bug, a hardware problem, a performance problem or a compatibility issue counts as a technical issue. Each of these narrower labels is a subcategory of a broader user intent category.